**Q: Which organization-level data settings affect whether Claude Code can publish artifacts?**

Three settings matter, and they work in two different ways. Artifacts are the live pages Claude Code publishes to claude.ai. They are unavailable when HIPAA is enabled for the organization, and unavailable when Zero Data Retention is enabled, because availability requires that neither is on.

Customer-managed encryption keys (CMEK) are handled differently. In an organization that uses CMEK, artifacts are off by default, and they become available only if an Owner turns them on for the organization. Whenever one of these conditions isn't met, Claude writes a local HTML file or says it cannot publish instead.